**`external_key_id` on Claude Platform on AWS**

`external_key_id`, the Workspace field that references a customer-managed encryption key and appears in the Anthropic Terraform provider's `anthropic_workspace` data source, has specific rules on Claude Platform on AWS. For an AWS KMS key, its value is the key's ARN. The organization's own key must be a single-Region key in the same Region as the Workspace. If that key is outside the Workspace's AWS account, it can be attached only by updating an active Workspace.